A summary of a business owner's email that begins with a one-line count, such as "63 emails since yesterday. 4 need you.", and ends with one approval question follows a seven-part layout. Between that headline and the approval prompt sit, in this order, Needs you, Drafted and waiting, Handed off, Covered by someone else, and Handled. This sequence is the digest shape defined for inbox-manager, a skill in the Small Business plugin from Anthropic.